# Can the Existing Eval Score Serve as the Baseline?

This decision guide is for teams migrating a Claude API harness to work with preserved thinking, the behavior of models such as Claude Fable 5.1 and Claude Mythos 5.2 in which the API checks each replayed `thinking` block against the conversation that produced it. A project with an eval validates the migration using three arms, and the first question is where the baseline comes from.

## What the baseline is

Arm 1 represents the harness as it is today. The protocol takes the eval's existing score for it, and nothing has to be rerun.

## The condition to check

Look at the runs behind that score and ask whether any request returned a 400 error from the preserved-thinking check.

- **No 400s from this check:** the existing score is a clean baseline.
- **One or more 400s from this check:** the existing score is not a clean baseline, and it should not be presented as one.

## Why the condition matters later

Arm 3 is the repaired harness: the code after its history-editing fixes, evaluated with `drop_block` set so that a mismatched block is dropped instead of failing the request. It has two targets. The test slice must show no `prefix_binding_mismatch` entries, which are the entries reporting that a thinking block's conversation record did not match, and the eval score must fall within noise of Arm 1.

The second target is defined entirely by the Arm 1 number. If that number comes from runs in which the check rejected requests, then "within noise of Arm 1" compares the fixed harness with a reference that those failures may have affected. Check the earlier runs for these 400s before using the score.